A freelance automation builder, Noor, wants a script inside a VM to call a paid API without the key ever being placed in the VM. The script already sends a dummy key and a leftover cookie.

`srt-proxy` from Anthropic Sandbox Runtime lets the decider, the separate process that approves each request, supply a credential in its allow verdict.

```json
{"t":"verdict","id":7,"action":"allow",
 "cred":"api","credential":"<1-8 KiB of printable ASCII, no spaces>"}
```

`cred` names the credential's class, and `credential` carries the value: 1–8 KiB of printable ASCII with no spaces. The verdict must have both fields or neither, and the credential applies to this one request.

Noor's dummy key and cookie do not travel with it. Every credential header the client sent (`authorization`, `proxy-authorization`, `cookie`, `x-api-key`, in any spelling) is removed first.